**Where a Zoom bot keeps its webhook secret token**

A Zoom Team Chat bot verifies webhook signatures with a secret token, and that token is stored in the variable `ZOOM_VERIFICATION_TOKEN`. Alongside it the bot needs its Bot JID, the account ID, the client ID and secret, and a server port of 4000. All six values make up the bot-level Chatbot API `.env` file shown in the Zoom plugin's team-chat setup guide:

```bash
ZOOM_CLIENT_ID=your_client_id_here
ZOOM_CLIENT_SECRET=your_client_secret_here
ZOOM_BOT_JID=v1abc123xyz@xmpp.zoom.us
ZOOM_VERIFICATION_TOKEN=your_webhook_secret_token
ZOOM_ACCOUNT_ID=your_account_id

PORT=4000
```